**`BetaMessageParam.content` in the Claude API TypeScript SDK v1**

In `@anthropic-ai/sdk` 1.0.0, the first TypeScript version to use API version `2026-10-21`, the `content` of a `BetaMessageParam` (the beta request message type) can be `undefined`. Ruling out a string therefore no longer proves that `content` is an array of blocks. Test for the array directly:

```typescript
// Before
const types =
  typeof message.content === "string" ? [] : message.content.map((block) => block.type);

// After
const types = Array.isArray(message.content) ? message.content.map((block) => block.type) : [];
```

The indexed type `BetaMessageParam["content"]` also includes `undefined`. `BetaMessageContentParam` is the type for the content of a user or assistant message.